The `source` field in a Claude Code `PostModelSwitch` hook's input (v2.1.251 or later) tells the hook what caused the session's model to change. It has five values. Three are shared with `PreModelSwitch`: `"command"`, `"picker"` and `"sdk"`. Two are added for this event: `"auto"` marks an automatic fallback or another change that Claude Code made on its own, and `"resume"` marks the model restored on resuming a session. The `requested_model` field follows `source`: it is `null` for `"auto"`, and for `"resume"` it holds the saved model setting that Claude Code restored.